Every night a garden-supply shop's batch script writes plant-care blurbs through the Messages API on the Claude API. One morning the log is full of 404 responses. The developer wraps the call in a retry loop, and each attempt fails the same way.

When nothing in the script has changed, the model ID is worth checking against Anthropic's list of model statuses. A model in the Retired state is no longer available, and requests to it fail. On the Claude API, the Messages API reports this as a 404 with the error type `not_found_error`.

Suppose the script names `claude-sonnet-4-5-20250929`. That model was retired on Anthropic-operated platforms on November 30, 2026, together with its dateless ID `claude-sonnet-4-5`. Sending the request again does not make a retired model available. The fix is to change the ID to the recommended replacement, `claude-sonnet-5-6`, or to another active model, and test the blurbs.